`client.beta.sessions.events.send` delivers events to a Claude Managed Agents session in the Python SDK. It takes the `session_id` and a list called `events`. For a user message, the event has the type `user.message` and a `content` list, which here holds one text block asking the agent to review the auth module.

```python
client.beta.sessions.events.send(
    session_id=session.id,
    events=[
        {
            "type": "user.message",
            "content": [{"type": "text", "text": "Review the auth module"}],
        }
    ],
)
```